A beta header on Claude Platform is the way a request opts into something that isn't yet in the standard API, whether an experimental feature or a new model capability. One example is `compact-2026-09-04`, the header that Messages API requests need for compaction and preserved thinking, where thinking blocks in turns kept after an API-written summary can stay valid. That feature is in beta and limited to select models.